**Q: The overview Claude gave me of our discovery was helpful, but the real fight is over two scope changes that never got change orders. Can it go deeper on only that?**

A follow-up prompt can ask Claude to deep-dive on one area of the discovery record, such as violations related to change orders in a project or contract. Ask it to pull every related email and document and tell the complete story of each item:

```
Zoom in on the two scope changes where they didn't issue change
orders. Pull every email and document related to those requests.
I need the complete story on each one—what we asked for, how they
responded, and when they later cited these as causing delays.
```

Confirm the citations, dates and quotes before using the results in filings.